An easier version of Hostinger's existing platform would not have been enough for the users the company was losing, according to Anthropic's case study. What they wanted was to state their vision in natural language and see the site or app appear instantly. The losses amounted to substantial early-stage user churn, caused by the steep learning curve of traditional web builders, which frustrated less-technical people. That diagnosis came from Dainius Kavoliunas, who led the resulting project as Head of Product for Hostinger Horizons.